**Q: We built a SaaS product on Claude and want to offer zero data retention to some of our customers on Covered Models. Can we just keep everything in the one workspace we already have?**

No. A platform that offers zero data retention (ZDR) on Covered Models to its eligible customers has to send those customers' traffic through a separate workspace, which you set up in the Claude Console. Before planning that work, check whether you can make the offer at all: offering ZDR on these models to your customers is only available to eligible platforms, under terms agreed with Anthropic. This workspace setup applies to Legacy ZDR, not Enterprise Frontier Safeguards (EFS). Your Anthropic account team is the contact for questions.